A nightly script at a 3D-printing bureau pulls the text of Claude sessions that ran on employees' laptops and files it in a team archive. One morning the log shows every session listed as usual, yet each request for the actual conversation has failed with a 503.

That pattern matches a key problem. The bureau runs Claude Enterprise with customer-managed encryption keys (CMEK), meaning that its own key encrypts its data. Compliance API local session transcripts, which come from sessions on users' machines, are encrypted with that key. If the key can't be used, the messages endpoint returns 503 Service Unavailable instead of transcript content, and session metadata is still listed.

The script should therefore not treat a successful listing as proof that transcripts are readable. The developer's next step is to check whether the organization's key is usable.